**The `tinysend-newsletters` skill**

`tinysend-newsletters` is one of two skills in the Tinysend plugin on the Claude marketplace. It covers reading how tinysend newsletters and issues did, starting a newsletter, writing and editing drafts, and sending an issue. Subscriber management is included too: adding, importing or removing subscribers. Its description says to use it when the person asks about their newsletters.